**Browsing the legal-clinic folder in claude-for-legal: it looks like every folder under `skills/` doubles as a slash command. Is that right, and who writes the `CLAUDE.md`?**

That's right. In the `legal-clinic` plugin of Anthropic's claude-for-legal repository, each skill under `skills/` is also a slash command of this form:

```
/legal-clinic:<skill>
```

The `memo/` folder, for example, corresponds to `/legal-clinic:memo`. As for `CLAUDE.md`, it is the professor's clinic configuration, and the cold-start interview writes it. That interview is the one-time setup the supervising professor runs, covering practice areas, jurisdiction, supervision style and the handbook or rules upload.